**How often to call the refresh function**

A job that runs every 15 minutes can miss the window in which Anthropic's full Linked billing refresh sample (Claude Platform OAuth, beta) renews a token. The sample refreshes when less than 10 minutes remain on the access token, so each customer needs a call more often than every 10 minutes. Two safeguards surround each refresh. A per-customer lock spans the read of the stored tokens through the write of the new ones. A flag is stored before the refresh token goes out, which blocks a second send after a crash. In Python that flag is `on_hold`:

```python
on_hold: bool = False  # True: the refresh token might have been used
```